**Findings about someone other than the patient**

A clinical note may mention a condition that belongs to a relative and not to the patient. When such a finding is exported to FHIR, it should land in `FamilyMemberHistory.condition` and stay out of the `Condition` resource. The test is the record's `experiencer` value, which names whom a finding is about: the rule applies whenever `experiencer != patient`. Anthropic's clinical-note-extract skill, in the anthropics/healthcare repository, defines this routing for its optional FHIR export.